# Review comments: a gateway change that affects Claude Code caching

*Context: a platform team routes Claude Code through its own LLM gateway to Amazon Bedrock using `ANTHROPIC_BEDROCK_BASE_URL`. A proposed change would flatten block-form system content into a plain string before forwarding.*

**Blocking: flattening drops the cache marker.** Claude Code sends `cache_control` markers that indicate what to cache. Converting block-form system content to a string removes the marker, with the same effect as deleting it outright. When markers vanish and the gateway still reports success, the complete conversation history bills as uncached input on every turn.

**On the alternative of rejecting marked requests.** A `400` error naming `cache_control` is less damaging, because Claude Code recovers from it. It retries with the marker relocated from its appended system context block to the last conversation message, and it leaves the marker there until the program exits. The conversation stays cached, but the system context block then bills as uncached input.

**What that block is.** Claude Code adds system context in the middle of a conversation, such as notices that files changed. It marks the block for caching regardless of provider or connection, unless `CLAUDE_CODE_DISABLE_EXPERIMENTAL_BETAS` is set. Setting that variable sends the block uncached.

**Bedrock does not need the flattening for caching.** At its own endpoint, Amazon Bedrock caches the block the way the Claude API does, and so do its Mantle endpoint, Google Cloud's Agent Platform and Microsoft Foundry.

**Requested change.** Forward the `cache_control` markers untouched. Behind a gateway, a custom `ANTHROPIC_BASE_URL` or a base-URL override like ours, marker handling decides what stays cached, and unchanged forwarding gives the block and the conversation the same caching as the provider's own endpoint.